**Quickest way in Python to see the most recently added credential on a Claude Tag Bundle?**

List the Bundle's credentials and look at the first one, because the paginated list comes back newest first:

```python
import anthropic

client = anthropic.Anthropic()

credentials = client.beta.organization.claude_tag.bundles.credentials.list(
    "capp_011CZkZjLP1cWxj5EtMmdgbq"
)

for credential in credentials:
    print(credential.id, credential.display_name)
```

The `for` loop in the Python SDK fetches further pages as needed, so the same code prints the full set for an audit or helps you locate a credential's ID. The newest entry may not be yours: the list also includes credentials that people added outside the API, such as in claude.ai. Listing is part of the Claude Tag API, a beta for Claude Enterprise organizations only.